**Q: AI pilot just wrapped up. What should the review dig into on the technical and adoption sides?**

A: For the post-mortem that follows each pilot, Anthropic's Enterprise AI Transformation Guide lists four technical areas to probe: system reliability, integration snags, data quality surprises, and infrastructure needs that only became apparent under real-world conditions. On user adoption, the guide says understanding it "requires detective work." It poses two questions to investigate: why some teams embraced the technology while others quietly resisted, and what practical barriers emerged.